**Questions and answers: how Claude Opus 4.7 behaves differently**

*What did Anthropic claim for the model?*
In "Best practices for using Claude Opus 4.7 with Claude Code", dated April 16, 2026, Anthropic described it as its strongest generally available model to date for coding, enterprise workflows and long-running agentic tasks. The article credited it with handling ambiguity better than Opus 4.6, much stronger bug finding and code review, more reliable carrying of context across sessions, and the ability to reason through ambiguous tasks with less direction.

*Why are some answers shorter than they were with Opus 4.6?*
Opus 4.7 calibrates response length to the complexity of the task and is not as verbose by default. Simple lookups get briefer replies and open-ended analysis gets longer ones. Anyone relying on a particular length or style should say so in the prompt. In Anthropic's experience, showing a positive example of the desired voice works better than a negative "Don't do this" instruction.

*Why might it search or read files less?*
Anthropic says Opus 4.7 makes fewer tool calls than Opus 4.6 and reasons more, and that this produces better results in many cases. A user who wants heavier tool use during agentic work should give guidance that explicitly covers when the tool should be used and why.

*Does a back-and-forth session differ from a single handoff?*
It can. Token usage and behavior may vary between autonomous, asynchronous agents with one user turn and interactive, synchronous agents with many. Opus 4.7 reasons more after user turns in interactive settings. Over long sessions this improves its coherence, instruction following and coding quality, though it tends to use more tokens.